Duplicate actions in a Zoom Meeting SDK macOS app are avoided by making callback, promise and event handlers idempotent, meaning that running one again has no further effect. The app also needs explicit handling for reconnects and waiting-room transitions, and it should tie each meeting or session state change to the participant's identity and role. These three practices form the event and state handling check in the Zoom plugin's Meeting SDK macOS 5-Minute Preflight Runbook (anthropics/knowledge-work-plugins).